**How failures surface in an MCP tool**

In version 2 of the MCP Python SDK, a tool is a Python function, and its failures fall into three groups depending on how the code meets them.

The first group is problems the tool can detect with a check. A booking API might answer with status 404 because no room has the requested ID, and an `if` statement catches that. The tool should then raise a `ToolError`, imported from `mcp.server.mcpserver.exceptions`. Raising it sends the message to Claude and sets the result's `isError` field to true. Writing `return {"error": "..."}` delivers the text without that flag, which makes the failure look like a successful answer.

The second group is problems that no `if` statement can see. When an API never responds, the tool holds no response to examine, and the library making the call raises an exception of its own. Because it isn't a `ToolError`, all that reaches Claude is a bare line such as `Error executing tool find_available_rooms`. A tool's author handles this group by catching the exceptions they expect, such as a timeout or a lost connection, and substituting their own error messages.

The third group is everything the author didn't anticipate. A tool doesn't have to catch every possible exception. The SDK records the uncaught ones in the MCP server's log, where the developer can trace the cause.